**Worked example: automating the morning report**

A shift supervisor has set up the Claude for Manufacturing plugin and wants the production numbers each morning. The relevant skill is Chain 3, the morning plant pulse, one of the plugin's five chains.

*Week one.* She says "morning report" herself at 6:15am. The page she gets is exactly the one that a scheduled run would produce. The plugin's README treats this as a legitimate way to start and claims that it is "still ninety minutes a supervisor gets back."

*Week two.* She wants the page ready without asking. A plugin cannot wake itself up, so she supplies the trigger by creating a scheduled task in Cowork. Claude Code's own scheduling would also serve. She points the task at this request:

```
run the morning production report for yesterday
```

*A missing file.* One night the export does not land in the folder. The chain still runs, and it states at the top of the page that the export is missing. It was built to run unattended, so it asks nothing, and it is idempotent, meaning that it is safe to repeat.

*Looking up the details.* The scheduling notes are in `shared/scheduling.md`. The same `shared/` folder holds the rules that every skill links, which cover approval gates, computed figures, replies and saved pages, and live dashboards. It also holds the contracts in `shared/contracts/` and the plant setup script in `shared/scripts/`. To read a skill itself, she looks under `skills/`, where each of the seventeen skills has a `SKILL.md` entry point and a `reference/` folder for detail.